An infrastructure administrator, Sergio, operates three remote Model Context Protocol (MCP) servers and has a description file for each. He is unsure which URL clients would expect and how to point to all three from one place.

The files are MCP Server Cards, the static server descriptions from SEP-2127 (created 2026-01-21). A card can be hosted at any unreserved URI, and `<streamable-http-url>/server-card` is reserved as the recommended location. For a server reached at `https://tools.example.com/mcp`, that gives:

```
https://tools.example.com/mcp/server-card
```

To cover all three, Sergio uses an AI Catalog, a protocol-agnostic mechanism for identifying AI artifacts, which can link to or embed multiple cards. For media types, the catalog format, and browser-oriented CORS and caching guidance, he follows `docs/discovery.md` in the `experimental-ext-server-card` repository.